A travel planner built on the Claude API has a main agent that hands flight and hotel research to subagents, helper agents that each take part of the task. Its developer has tried different settings on the main agent only, and trips still take too long to plan.

In a measured latency search, which weighs speed changes on an eval, the subagents' model and effort are a separate axis. She searches it the same way as the main model's, laying out the models the account can call and the effort levels each accepts, and testing them against the current setup.

The cost limit per task, the most she will pay for one planned trip, applies to the whole configuration. Main agent and subagents are judged against it together.